**Your connectors list on Team and Enterprise plans**

The members' connectors list at claude.ai/customize/connectors/yours shows any custom connector that has been added in a Claude Team or Enterprise organization's settings, labeled as custom. A custom connector is a remote Model Context Protocol (MCP) server added by URL. Each member opens the list, finds the connector with the custom label, clicks **Connect** if that button shows, and signs in if the server asks.